**Q: After a few issuing attempts I've lost track of which `tls.key` pairs with which `tls.crt`. Any quick test before these go to our Claude Enterprise MCP tunnel?**

Compare the public key in the certificate with the one derived from the private key. With OpenSSL 3, in the directory that holds both files, run:

```bash
[ "$(openssl x509 -in tls.crt -noout -pubkey)" = "$(openssl pkey -in tls.key -pubout)" ] && echo "key matches"
```

The key check passes on two conditions together: the command prints `key matches`, and no passphrase prompt appears. A prompt counts as a failed check even when the match message follows. The server certificate also needs to pass the trust and hostname checks before deployment.